**The load test panel in the MCP Inspector web client**

The load test panel of the MCP Inspector web client loads either the selected tool or a pasted scenario, such as a mix of tools, resources and prompts. Its settings are the concurrency, the rate, the duration or request count, and a warm-up. An empty rate means as fast as possible. Comma-separated values in **Steps** run stepped load instead, by concurrency or by rate. Choosing **Start** begins the run.